The developer of a coworking space directory has submitted neighbourhood blurbs to Claude as one bulk job from PHP, waited for it to finish, and guessed at the last line: `$client->messages->batches->results($batch->id)`. The guess looks natural, and it is wrong.

No `results()` method exists on `$client->messages->batches` in the Claude PHP SDK. The Message Batches API has exactly one method for fetching results there, `resultsStream()`, which is called with the batch's ID and iterated entry by entry:

```php
foreach ($client->messages->batches->resultsStream($batch->id) as $entry) {
    echo $entry->customID, ': ', $entry->result->type, "\n";
}
```

If the directory's importer prefers a plain array, the loop can fill one itself, keyed by `$entry->customID`, because entries arrive in any order. The loop belongs after polling, once `retrieve($batch->id)` shows `processingStatus === 'ended'`.